A site reliability engineer is writing an incident timeline. After a protective cutoff tripped on the company's prompt-inspection setup for Claude, three people saved changes within an hour, and nobody remembers which save cleared it.

The cutoff is the Inference hooks circuit breaker. Inference hooks send prompts to the organization's endpoint for a verdict, and the Compliance API lists each configuration save:

```
GET /v1/compliance/activities?activity_types[]=inference_hooks_config_updated
```

On each activity, `reset_circuit_breaker` records whether the update carried an explicit request to clear the breaker. An ordinary edit does not clear it, because a tripped breaker otherwise survives configuration updates. One exception matters for the timeline: the breaker also clears whenever an update enables enforcement. The engineer therefore looks for a save with `reset_circuit_breaker` true, and also for a save that turned enforcement on, comparing `enabled` across activities.